**Closing clauses and hidden restrictions in the triage-nda screen**

The triage-nda skill, part of the legal plugin in Anthropic's knowledge-work-plugins repository, instructs Claude to screen an incoming non-disclosure agreement (NDA) against ten groups of criteria. The last four groups cover what happens to disclosed material, what remedies apply, which provisions do not belong, and where disputes are heard.

Return and destruction comes first among them. The obligation should be triggered on termination or upon request, and it should cover returning or destroying the confidential information and all copies. A retention exception should allow the receiving party to keep copies required by law, regulation or internal compliance/backup policies. Certifying that destruction took place is reasonable in the skill's view, while a sworn affidavit is onerous.

On remedies, an acknowledgment that breach may cause irreparable harm and that equitable (injunctive) relief may be appropriate counts as standard. Liquidated damages, meaning damages determined in advance, should be avoided in NDAs. In a mutual NDA, the remedies should apply equally to both parties.

Several provisions are to be flagged as problematic: employee non-solicitation, non-compete terms, exclusivity that restricts either party from entering similar discussions with others, standstill provisions outside an M&A context, and any IP assignment or license. Audit rights are also flagged, since the skill calls them unusual in standard NDAs.

The final group concerns governing law and jurisdiction. Claude is told to check for a well-established commercial jurisdiction and to confirm that governing law and jurisdiction are in the same or related jurisdictions. A standard NDA should have no mandatory arbitration, because litigation is generally preferred for NDA disputes.

The skill assists with legal workflows and does not provide legal advice.